**Which certificates and which settings Claude Code trusts**

Claude Code runs in several forms, among them the command-line interface (CLI), the VS Code extension and the self-hosted runner. Version 2.1.307 (October 21, 2026) brought several of them in line with the CLI's handling of trusted certificates.

In the VS Code extension, two kinds of traffic were affected. Voice dictation was changed to filter its trusted certificates as the CLI does, and so were the requests that the extension makes for itself. The extension's own requests also gained trust in the certificate file that `NODE_EXTRA_CA_CERTS` names. The extension accepts that name from two places: the environment and user settings.

On the self-hosted runner, the change applied to the certificate file built for Anthropic-managed git. That file was given the same CLI-style filtering. To show the effect, the runner emits a `[runner:warn]` line with the count of certificates that were left out, and an operator can read it after upgrading.

The place where a value is written also matters for screen reader mode, and the list of accepted places differs. According to the 2.1.307 release notes, a rule in force since 2.1.305 limits `axScreenReader`, and `CLAUDE_AX_SCREEN_READER` inside a settings `env` block, to user settings, managed settings and settings supplied through `--settings`. A person who relies on a screen reader and has set either one in some other settings file needs to move it to one of those locations for it to take effect.